Rewriting the test runner is off the table for a team building an astronomy-club observing planner. It saves raw content blocks and token usage in its own folder structure, and the team still wants trend charts and side-by-side transcripts.

The full viewer of the claude-api skill's hill-climbing workflow (`build-report.mjs`, used in `/claude-api hillclimb` runs) accepts a run directory of a different shape through a small adapter, typically a few dozen lines. It follows the report schema that ships with the skill in `shared/evals/report/` and has three jobs:

1. Assemble `Turn[]` from the raw content blocks.
2. Compute `RepResult.perf` from `usage`.
3. Declare the team's metrics.

The adapter is handed to `render()` directly, and the planner's runner keeps its layout. Adapters are a full-viewer feature, so this route needs `build-report.mjs` on disk.